**Q: I'm new to this. I typed `/ship https://git.example.com/team/app` in the Claude Code CLI to connect our Bitbucket Data Center server, and now it wants a token. What do I do?**

That depends on how it asks, and the same applies to a self-hosted GitLab server:

* **A dialog asks for a token**: create one and paste it into the dialog.
* **`/ship` prints steps to create and save a token**: follow them in another terminal. Wait until Claude's review finishes, then retype the same `/ship` command, address included.

If Claude Code asks about your server, select **Yes**, because the preselected answer skips `/ship`'s own commit and push. Do this only for a server that you trust: `/ship` and `/steward` send your saved password or token to its web API.